**Q: I've always prompted users by calling `server.elicitInput` from my MCP server. I assumed that still works on the 2026-07-28 protocol, but now it errors. What did I break?**

Nothing in your code broke; the pattern itself belongs to the legacy era. Calling `server.elicitInput` sends a request from server to client, and server-to-client requests aren't allowed on a 2026-07-28 connection, so the call errors. The MCP Inspector's test servers show the same failure with their `collect_elicitation` preset, which uses that legacy pattern.

The modern replacement is multi-round tool results (MRTR). Your tool returns `input_required` with the elicitation embedded in the result, the client answers it, and the client retries `tools/call` under a fresh JSON-RPC id until the call reaches `complete`.